**Our client sometimes hangs after answering a tool call. It approves the call and then blocks until `session.status_idle` shows up. I thought every answer was followed by that event. We're on self-hosted Claude Managed Agents 0.20.0.**

That belief isn't safe on 0.20.0. If the tool call is already closed when your answer arrives, an idle event might never follow. This covers all three kinds of answer: approving the call, denying it, and sending a result for it.

A repeated answer to a call that has closed is the case to look for in your logs. Change the client so that it doesn't wait on `session.status_idle` after it answers such a call.